**`forceRemoteSettingsRefresh` with Bedrock or Agent Platform**

`forceRemoteSettingsRefresh` doesn't stop Claude Code self-hosted environment sessions that send model requests to Bedrock or Agent Platform. The key keeps a session from starting when its fetch of server-managed settings fails, but sessions on these two providers never make that fetch. They start whether or not the key is set. To enforce rules for them, use the `managed-settings.json` in the runner image instead. Self-hosted environments run cloud sessions on your own infrastructure and are in public beta on Team and Enterprise plans.